`commands/ci/build.md` is a sample command file in enterprise-devops, the made-up Claude Code plugin in the plugin-structure skill's advanced example (plugin-dev plugin, anthropics/claude-plugins-official). It opens with YAML frontmatter and continues with a Markdown body. That body describes four steps: Validation checks prerequisites, Trigger starts the build through the github-actions MCP server, Monitor tracks progress, and Report summarizes results.

```markdown
---
name: build
description: Trigger and monitor CI build pipeline
---
```